A hotel holding company wants to bill each of its brands for October's Claude spend. Every brand is a child organization linked under the parent, and the developer needs one figure per brand.

The cost endpoint of the Usage and Cost Analytics API (in beta) does this when called with a `read:analytics` key created at the parent organization level and grouped by `organization_id`. In the Python SDK:

```python
client = anthropic.Anthropic()

rows = client.beta.organization.analytics.cost.list(
    starting_at="2026-10-01T00:00:00Z",
    ending_at="2026-11-01T00:00:00Z",
    group_by=["organization_id"],
    limit=100,
)

for row in rows:
    print(f"{row.group.organization_id}: {row.cost.amount} cents")
```

`ending_at` is exclusive, so November 1 closes October exactly. `row.group.organization_id` identifies the brand, and `row.cost.amount` is a decimal string in cents: `"41280.000000"` is $412.80. The SDK sends the required headers and fetches further pages during iteration, so `limit=100` sets only the page size.